**Q: I wanted to export a session transcript from Claude Desktop and attach it to a bug report, and neither option works. Could our HIPAA configuration be the reason?**

Yes. On a HIPAA-ready Claude Enterprise plan, applying the HIPAA configuration to Claude Code (local mode) and Cowork (local mode) makes these features that send session content out unavailable:

- publishing and sharing artifacts, public links included
- exporting session transcripts from Claude Desktop
- uploading files from a Claude Code session to a member's Claude account
- feedback, bug reports, ratings and surveys
- crash and error reports sent to third-party tools

OpenTelemetry export to your organization's own monitoring tools does remain available, but Anthropic's Business Associate Agreement (BAA) doesn't cover it.